**Onboarding memo: getting access to our Claude deployment on Microsoft Foundry**

Welcome to the team. Our services reach Claude through Claude in Microsoft Foundry, and this memo covers the access problems you can fix yourself.

Requests authenticate either with an API key or with a Microsoft Entra ID access token. Entra ID tokens go in the `Authorization: Bearer {TOKEN}` header.

If you use an API key and receive `401 Unauthorized` or `Invalid API key`, compare your key with the real one. Open the Foundry portal, go to **Build** > **Models**, select the deployment and look at its **Details** tab.

If you use Entra ID, a `401 Unauthorized` calls for a look at the token instead. It must be valid and unexpired, and these tokens typically last 1 hour. A token that you fetched before a two-hour meeting has probably lapsed, so obtain a new one. The Azure CLI can issue tokens with `az account get-access-token`.

`403 Forbidden` points somewhere else: your Azure account might lack the necessary permissions. Access is governed by Azure role-based access control (RBAC), so make sure that an appropriate role is assigned to you. **Foundry User** and **Cognitive Services User** are two examples of suitable roles.

You may also be asked to turn on Azure logging for a service you own. Those logging services are configured within our Azure subscription. Enabling them grants Microsoft and Anthropic no access to our content beyond what billing and service operation require.